A cleanup script fails to compile. Tomás, a site reliability engineer at a game studio, wanted to retire an outdated federation rule in his Anthropic organization and wrote a call named `delete`, out of habit from other resources.

Federation rules have no delete method in the Anthropic TypeScript SDK; the method for retiring one is `archive`. Three methods under `client.organization.federation.rules` act on a single rule, and all three take the rule's ID first and return a `FederationRule`. `retrieve` reads it with GET /v1/organizations/federation_rules/{federation_rule_id}. `update` changes it with a POST to the same path and also takes a params object. `archive` sends POST /v1/organizations/federation_rules/{federation_rule_id}/archive.

```ts
const rules = client.organization.federation.rules;

const current = await rules.retrieve(federationRuleID);
const changed = await rules.update(federationRuleID, { ...params });
const archived = await rules.archive(federationRuleID);
```

Tomás replaces his `delete` call with the `archive` line.